`scvi.model.SCVI.load` and `scvi.model.SCANVI.load` load the pre-trained reference model in the first step of scArches (single-cell architecture surgery) query mapping, as described in the scvi-tools skill of Anthropic's bio-research plugin. The SCVI form loads a saved reference model, and the SCANVI form loads a scANVI model for label transfer. The reference model must have been trained with scvi-tools.

```python
import scvi

reference_model = scvi.model.SCVI.load("reference_model/")

# Or load scANVI for label transfer
reference_model = scvi.model.SCANVI.load("reference_scanvi_model/")
```